Three agents share the work of drafting a grant proposal in one Claude Managed Agents session: one gathers background, one writes, one checks the budget tables. The nonprofit's progress page has a row for each, updated by webhook notifications, and the developer has been matching timestamps to guess which row a notification belongs to.

The event itself carries the answer. On June 9, 2026, the `session.thread_*` webhook events gained a `session_thread_id` field that identifies the multiagent thread that triggered the event. The `*` stands for the various thread event names that begin with `session.thread_`.

In the webhook handler, read `session_thread_id` from each such event and use it as the key for the progress rows. Events from the writer's thread then update the writer's row, and the timestamp matching can be deleted.